**Case study: the search that kept coming back empty**

A travel team ran an agent on `claude-sonnet-5-5` through the Claude API with the regex variant of the tool search tool, which matches Python patterns against a catalog of deferred tools. Users asking about delayed trains got no tool call, although a deferred tool named `rail_status` existed.

The team first suspected an outage. Their logs showed otherwise. The `tool_search_tool_result` blocks held content of type `tool_search_tool_search_result` with an empty `tool_references` array. A failed search would have produced `tool_search_tool_result_error`. These searches had run normally and matched nothing, which is not an error.

An engineer guessed that the capitalized "Rail" in the description was at fault, but matching is case-insensitive. She then tested the logged pattern against the tool's fields in Python:

```python
import re

fields = ["rail_status", "Rail service lookup", "svc_id", "Service identifier"]
for text in fields:
    print(re.search(r".*train.*", text, re.IGNORECASE))
```

The list covers the four things tool search examines: name, description, argument name and argument description. All four lines printed `None`. The model had searched with a broad pattern, `".*train.*"`, in the same style as `".*weather.*"`, and the word "train" appeared nowhere in the definition.

The fix was editorial. The description became "Check train delays and rail service status", adding the common keywords that make a deferred tool easier to discover.

The team noted one option for later. If they need a method the built-in variants don't provide, such as embeddings or semantic search, they can write a custom search tool that returns `tool_reference` blocks. The API expands those references the same way it expands built-in results.